An orchestra's archive tool answers questions about decades of board minutes, with each upload running to around 60k tokens. Short files come back accurate through the Claude API, but answers about the long ones sometimes mention decisions that appear nowhere in the text.

These uploads are past the point where quote extraction is recommended. For documents longer than 20k tokens, ask Claude to pull out word-for-word quotes before it does the actual task. Working from verbatim passages grounds the response in what the document really says, which reduces hallucinations, meaning statements that are false or inconsistent with the supplied context.

```text
<minutes>
{{MINUTES}}
</minutes>

1. Extract exact quotes about the decision to change concert halls.
2. Use those quotes to explain when and why the move was approved.
```

The technique lowers the error rate but does not bring it to zero, so archivists should confirm important dates themselves.